**Q: So once data-consolidate has run, every other skill in Claude for Manufacturing reads only its dataset and never touches a raw export?**

Not quite. The data-consolidate skill is the plugin's foundation layer: data-dependent skills read its dataset by default instead of going back to the raw data, and it is the only place where sources are joined and key mismatches classified.

But the skill says "by default" is exact, not a hedge. Three skills also read a raw export, and it says they are right to do so, for two reasons. The consolidated dataset carries no high-frequency sensor trace, and a normalized value is not always the value as recorded. The details are in `shared/contracts/consolidated-dataset.md`, under *What this dataset is authoritative for*.